The Open Targets Platform is described by the Open Targets listing in the Claude marketplace as "a comprehensive tool that supports systematic identification and prioritisation of potential therapeutic drug targets." According to that listing, the platform integrates publicly available datasets and uses them to build target-disease associations, meaning links between a drug target and a disease, and to score those associations.